**Q: My Claude API federated token exchange just says "Authentication failed". How do I get a more detailed error in the response?**

You can't get one from the response. With Workload Identity Federation (WIF), a workload trades a JWT from its identity provider for a short-lived Anthropic token at `POST /v1/oauth/token`. When that JWT is denied, the endpoint returns a `401` `authentication_error` whose message is always `Authentication failed`, whichever check failed. The opacity is intentional, since a distinguishable error would let a caller probe rule configuration. The actual deny reason is recorded in the authentication history in the Claude Console, on the entry for that attempt, so look there instead of parsing the response body.